**Fields and meaning of `agent.thread_message_sent`**

`agent.thread_message_sent` says that the thread whose stream carries the event sent a message to another thread. It occurs in Claude Managed Agents (beta) multiagent sessions, where a coordinator and its subagents each run in their own thread. `to_session_thread_id` and `to_agent_name` identify the recipient, and `content` holds the message. On the primary stream, which is the session-level stream showing the coordinator's trace, the event means the coordinator handed an agent a task or a follow-up.